Missing a live session does not mean missing its content, because recordings will be shared with those who can't make it at the scheduled time. Joining all of the sessions takes only one sign-up: after registering once, the registrant is added to each of them. These are the attendance terms of the Claude Code webinar series hosted by Anthropic.